Mei is writing an automated test for a provisioning script that grants a build system access to her Anthropic organization. She needs assertions that prove the creation step worked, and an identifier to store for later steps.

The script calls Create Federation Rule in the Claude API, `POST /v1/organizations/federation_rules`, with an OAuth access token carrying the `org:admin` scope. A successful request returns HTTP 200 and a federation rule object, the authorization rule that binds an external OIDC identity to Anthropic. Two of its fields identify it:

```json
{
  "id": "fdrl_01SDCCSbTxrXDpWc1phhtcfK",
  "type": "federation_rule"
}
```

Her test can check that the status is 200 and that `type` equals `"federation_rule"`, then save `id`, the rule's tagged ID. That ID is useful afterwards: additional workspaces can be added through the `/federation_rules/{federation_rule_id}/workspaces` sub-resource.